**When I pick a button in the iOS simulator and hit Add to chat, what does Claude actually get?**

Claude receives details of each element that you added, such as a picture of the element and its accessibility label and value. The details reach Claude when you send your message. This applies to elements added with **Select element**, the control under the device in Claude Code Desktop's iOS Simulator pane that lets you click part of your app's screen to show Claude which one you mean. **Select element** requires Claude Desktop v18.58791.0 or later, and the pane is in public beta on macOS.